**Worked example: pricing a refusal retry from `claude-opus-5-5` to `claude-opus-4-8`**

A Python application sends a cached conversation to the Claude Messages API and retries on another model if the request is refused. It uses fallback credit (beta), in which the refusal supplies a token that lowers the price of the retry. With `client = anthropic.Anthropic()` and a `messages` list in place, the code is:

```python
def send(model, messages, token=None):
    return client.beta.messages.create(
        model=model,
        max_tokens=1024,
        cache_control={"type": "ephemeral"},
        messages=messages,
        fallback_credit_token=token or anthropic.omit,
        betas=["fallback-credit-2026-07-01"],
    )


response = send("claude-opus-5-5", messages)
details = response.stop_details
if details and details.type == "refusal":
    response = send("claude-opus-4-8", messages, details.fallback_credit_token)
```

Prompt caches are separate per model, so the retry cannot reuse what the first model cached. Ordinarily it would pay the write price, which exceeds the read price. The token changes the billing for whatever the first model read from its cache: that part is charged as a read.

For illustration, assume 100,000 cached tokens and a fallback input price of $5 USD per million tokens:

| Retry | Cost of caching those tokens again |
|---|---|
| Without the token | $0.625 USD |
| With the token | $0.05 USD |

The price here is an assumption, and cache read pricing differs by model, so recompute for the model you actually use. The refusal itself and the retry's other tokens still appear on the bill at their usual rates.

This code is needed only for a custom retry. An application content with standard behavior can use server-side fallback or client-side fallback, both of which claim the credit automatically.